A cost calculator that multiplies every Claude model's base input price by 10% will overstate prompt cache reads for eight models. The right multiplier is 5% for Claude Sonnet 5.5, Claude Sonnet 5.6, Claude Opus 5.5, and Claude Opus 5.6. It drops to 2.5% for Claude Fable 5.1, Claude Mythos 5.1, Claude Fable 5.2, and Claude Mythos 5.2. Ten percent is only the standard cache read rate, so the calculator needs a per-model value.